**I moved my project from claude.ai/design to Claude and the canvas is gone. Where are the drawing tools? Did something break?**

Nothing broke. A project moved from standalone Claude Design opens in Claude one page at a time, without a canvas and without drawing or insert tools. The bar at the bottom holds only Comment and Ask Claude, while Pages, Export and Properties sit at the top.

To get the full canvas and its tools, convert the page. If you can edit the project, open the page and click "Convert to Artboards"; some pages show "Convert to Slides" or "Convert to Doc" instead. Claude makes a new artifact and leaves the page unchanged, and the conversion counts toward your usage limits.